**Finding Claude skills for Databricks work**

Someone who wants Claude to help with a classic-to-serverless migration, with Declarative Automation Bundles (DABs), or with Spark Declarative Pipelines can find skills for those topics in a single package. The same package also has skills for Lakeflow Jobs, Model Serving, Lakebase, Databricks Apps and the Databricks CLI. It appears in the Claude plugin marketplace under the name Databricks, with an "Add to Claude" option on its page.